`agent.thinking` is one of two values that the `event_deltas[]` query parameter accepts on a Claude Managed Agents (beta) stream. Previewing it produces only an `event_start`, which signals that a thinking block has started. No `event_delta` events come after it. The preview is concluded by the buffered `agent.thinking` event, a progress signal that holds no thinking content.